**Worked example: three checkboxes on a hook entry**

Suppose a member of the Anthropic DevRel team prepares a new hook entry for anthropics/claude-code-playground, the team's GitHub repository of Claude Code setups, skills and demos. The entry goes in a folder of the form `claude-code/hooks/<name>/`. The repository's pull request template includes a checklist called Pre-flight, and the author reads three of its seven lines against the draft:

```markdown
- [ ] Public models only; nothing unreleased is used or mentioned
- [ ] Entry README follows `_template/README.md` and the pre-flight scan passes
- [ ] No automation added that pushes to, or opens PRs against, the public repo
```

**Models.** The hook uses only a public model, but a comment in the draft refers to an unreleased one. The line forbids mentioning anything unreleased as well as using it, so the author deletes the comment before ticking the box.

**README and scan.** The draft README was written in a layout of the author's own. Because an entry's README has to follow `_template/README.md`, the author rewrites it to match. This checkbox has a second condition, which is that the pre-flight scan passes, and the box stays empty until both are true.

**Automation.** The draft also contains automation that would open a pull request against the public repository whenever the hook changed. The checklist rules that out. Switching the automation to push directly would not help, since automation that pushes to the public repository is excluded by the same line. The author removes it.

With those three boxes ticked, four checks remain, and the full checklist is in `_template/PREFLIGHT.md`.